# Writing a deployment check for a prompt cache pre-warm (Python SDK)

A pre-warm is a Claude Messages API call with `max_tokens=0` that writes a shared prefix to the prompt cache before users show up. Its response is predictable enough to assert on during a deploy. The system text here is shortened; a real prefix must reach the minimum cacheable token count for the model and platform.

```python
client = anthropic.Anthropic()

prewarm = client.messages.create(
    model="claude-opus-5-6",
    max_tokens=0,
    system=[
        {
            "type": "text",
            "text": "You are an expert software engineer...",
            "cache_control": {"type": "ephemeral"},
        }
    ],
    messages=[{"role": "user", "content": "warmup"}],
)

assert prewarm.stop_reason == "max_tokens"
assert prewarm.content == []
assert prewarm.usage.output_tokens == 0
print(prewarm.usage.cache_creation_input_tokens)
```

`system` is a list of blocks so that the breakpoint can sit on the text block. The user message is only a placeholder: any string containing non-whitespace characters works, and the model reads it without ever answering it.

The three assertions describe a normal outcome. The API returns immediately after reading the prompt and writing the cache, so the content array is empty while `usage` is complete. Billing includes no output tokens, but the call is not necessarily free. When the prefix is not already cached, it incurs a cache write charge like any other request.

The printed value answers whether a write occurred. A sample response contains:

```json
"usage": {
  "input_tokens": 8,
  "cache_creation_input_tokens": 5120,
  "cache_read_input_tokens": 0,
  "cache_creation": {
    "ephemeral_5m_input_tokens": 5120,
    "ephemeral_1h_input_tokens": 0
  }
}
```

All 5120 written tokens fall under the 5-minute counter, matching the default breakpoint with no `ttl`. Avoid asserting unconditionally that the write count is positive, because a write happens only when the prefix was not cached yet.